A solo product lawyer named Tomás has two separate problems. His mornings disappear into triage, and his afternoons get interrupted by pointed questions about things he reviewed long ago. He assumed he would need a different tool for each.

One skill covers both: `/brief`, which comes with the Legal plugin in Claude Cowork. It has two modes. Daily mode sorts the morning into a short memo of what's due today, what's new, and what's urgent, and it suits a morning schedule. Topic mode answers one specific question on demand, such as whether a feature change reopens an earlier review, and returns a cited answer. Because both modes belong to the same skill, Tomás sets it up once. The knowledge of where his reviews live carries over from the morning memo to every individual question.